A text embedding is a numerical representation of the meaning contained in some text. It converts words and sentences into a format that computers can work with mathematically. In a RAG (retrieval-augmented generation) system built with Claude on Google Cloud's Vertex AI, text embeddings are what semantic search uses to represent the meaning of the user's question and of each chunk extracted from a document.